An assistant corporate secretary sees three different symbols beside his tools during setup of Anthropic's corporate-legal plugin and wants to know what each means and what to do once the board portal is hooked up next week.

The plugin's cold-start-interview skill reports each integration in one of three states:

- ✓ means connected and tested.
- ⚪ means configured but not verified. It comes with a one-line how-to, and he confirms it in his MCP settings.
- ✗ means not found. The report names the manual alternative that the feature will fall back to and explains how to connect.

After setting up a connector later, he re-runs the check:

```
/corporate-legal:cold-start-interview --check-integrations
```

That option skips the interview and repeats only the connection check. He doesn't need every integration, since core features work with file access alone.